A garden center chain has a Python service and a PHP storefront, and both need to drop each new customer message into a Claude classification prompt. The developer's first attempt glued the message onto the end of the instructions, with nothing marking where it began.

Anthropic's Python ticket routing example uses a function with an f-string template. It opens by giving Claude a role and wraps the ticket in `<request>` tags. In shortened form:

```python
def classify_support_request(ticket_contents):
    classification_prompt = f"""You will be acting as a customer support ticket classification system.

        Here is the customer support request you need to classify:

        <request>{ticket_contents}</request>
        """
```

The full prompt continues with format instructions, valid intents and examples. Only the spelling of the variable changes across SDK languages: `ticket_contents` in Python, `ticketContents` in TypeScript, C#, Go and Java, and `$ticketContents` in PHP, which is what the storefront would use.